Top-level `effort` invalidates the messages cache when it changes between Claude API requests. Per-message effort, under the beta `mid-conversation-output-config-2026-07-01`, avoids that by carrying the new value in an empty system message:

```json
{"role": "system", "content": [], "output_config": {"effort": ...}}
```

Subject to platform availability, it works on Claude Fable 5.1 and 5.2, Claude Mythos 5.1 and 5.2, Claude Opus 5, 5.5 and 5.6, Claude Sonnet 5.5 and 5.6, and Claude Haiku 5.5 with thinking on.